Pass, Further Diligence and Hard Pass are the three verdicts Claude can give an inbound deal when it works with Anthropic's private-equity plugin. The verdict comes with arguments for and against: 2-3 bullets making the bull case (why the deal could be good) and 2-3 bullets making the bear case (key risks and concerns). Claude also lists the key questions that a first call would need to answer. Together these make up the quick assessment step of the deal-screening skill in anthropics/financial-services.